The cold-start-interview skill belongs to the legal-clinic plugin in Anthropic's claude-for-legal GitHub repository. It is the supervising professor's one-time setup for a law school clinic, and it covers four things: the clinic's practice areas, its jurisdiction, its supervision style, and the upload of its handbook and rules. The professor starts it with this command:

```
/legal-clinic:cold-start-interview
```

Two optional arguments are accepted, shown in the skill's argument hint as `[--redo] [--check-integrations]`.